# How to set up in-app Google sign-in for Claude Desktop on 3P

These steps are for an administrator who runs Claude Desktop on 3P (Claude Desktop with third-party inference) against Google Cloud's Agent Platform, formerly Vertex AI, and whose users have Google Workspace or Cloud Identity accounts.

1. **Supply the OAuth client.** Put the ID of a Desktop-app Google OAuth client in `inferenceVertexOAuthClientId` (since 1.2581.0). With it, users get Sign in with Google and need no credentials file.
2. **Add the secret.** Set `inferenceVertexOAuthClientSecret` to that client's secret. Google doesn't treat this kind of secret as confidential, so it can be set from the Admin Console.
3. **Decide on scopes.** Leave `inferenceVertexOAuthScopes` (since 1.2581.0) empty to get the default, which uses cloud-platform on Vertex AI and claude.api otherwise. To override it, enter the scopes separated by spaces.
4. **Shorten the account chooser, if you like.** `inferenceVertexOAuthLoginHint` (since 1.12603.0) pre-fills Google's account chooser and forwards the user to your federated identity provider. The app replaces `{username}` with the OS login name.
5. **Prepare SSH hosts.** On Vertex AI the sign-in token stays on the user's computer, so Code sessions over SSH don't use it. Each user runs this command on every Linux or macOS host:

```bash
gcloud auth application-default login --no-launch-browser
```

Step 5 differs on Claude Models on Google Cloud, the offering that Anthropic manages. There, SSH sessions do use the Google sign-in while the scopes are the default ones; wider scopes keep the token local and bring the `gcloud` command back.

The resulting values might look like this, with scopes left unset:

```text
inferenceProvider                 vertex
inferenceVertexProjectId          your-gcp-project
inferenceVertexRegion             us-east5
inferenceVertexOAuthClientId      1234567890-abc123.apps.googleusercontent.com
inferenceVertexOAuthClientSecret  GOCSPX-xxxxxxxxxxxxxxxxxxxx
inferenceVertexOAuthLoginHint     {username}@example.com
```